cURL's `-g` option makes it send the square brackets in a Usage and Cost Analytics API URL as written, which project tag forms such as `tags[claude_project][cost_code][]=CC-4410` rely on. A handwritten URL also needs URL encoding: encode any value with spaces or other special characters, such as `+` or `&`, and encode a `+` or `=` in a key. That encoding step is only for URLs written by hand, because the SDK and the `ant` CLI encode keys and values themselves. Project tag reports are in beta (`analytics-usage-cost-2026-08-24`).